An agent defined in Claude Managed Agents has no `thinking` field. Without that field, it also lacks a display setting, which on the Messages API is where the value `"titles"` goes. The feature ruled out as a result is thinking titles, a beta that streams short lines saying what Claude is working on during reasoning. A developer who needs those lines must call the Messages API, the one product that provides them; within Managed Agents, session events are the way to track an agent's progress.